Every parameter of a tool in the Go Model Context Protocol (MCP) weather server has a name and a short description, and both are written as struct tags on a Go input struct. The name goes in the `json` tag, while the descriptive text goes in the `jsonschema` tag. For the alerts tool, which takes a US state code such as CA or NY, the resulting struct is `AlertsInput`:

```go
type AlertsInput struct {
	State string `json:"state" jsonschema:"Two-letter US state code (e.g. CA, NY)"`
}
```